**No token left does not always mean a normal finish**

Running out of resumption tokens tells an application only to stop resuming. The response may have been refused, asked for a tool, exceeded the context window, hit its length limit, reached the server timeout or paused. A refused response needs particular care: leave its tool calls unexecuted. To tell these endings apart in Resumable Messages (beta on the Claude API), read `stop_reason`, and apply the feature's stop-reason rules when it is `refusal`, `tool_use`, `model_context_window_exceeded`, `max_tokens`, `server_timeout` or `pause_turn`.